Setting `git.repository_skills` to `false` changes one thing on a self-hosted Claude Managed Agents server: the server stops telling a session's agent to look for skills in the `.claude/skills` directory of the session's repositories. The skill files stay in the repository, so an agent that lists the repository's files can still find a skill and follow it. The setting defaults to `true`, and its environment variable is `CMA_GIT__REPOSITORY_SKILLS`. Under either value, a person who can commit to that directory has a route to instruct the agent.